A developer who wants at most 20 results from a list call in the Anthropic CLI (`ant`) might try setting the page size to 20 with `--limit`. That does not cap the output: `ant` paginates list endpoints automatically, and the flag controls only how large each server page is. To bound the total across all pages, the correct flag is `--max-items N`, here `--max-items 20`.